# How to get Activity Feed access in a standalone Claude Console organization

These steps apply to an eligible standalone Claude Console organization, one that has no parent organization above it. The goal is to read the Activity Feed, the Compliance API's log of who did what and when. Order matters, because the key's scope depends on the state of the organization at the moment the key is made.

1. **Enable the Compliance API first.** In an eligible standalone Claude Console organization, this is done by an organization admin.
2. **Create a Console Admin API key afterward.** An organization admin creates it in Claude Console. The key receives the `read:compliance_activities` scope only when the Compliance API is enabled for the organization at creation time. An Admin API key made earlier, while the API was off, lacks that scope, so create a new one.
3. **Check the prefix of the key you deploy.** An Admin API key starts with `sk-ant-admin01-`. A key that starts with `sk-ant-api03-` is a regular Claude API key, which authenticates calls to Claude models and is not accepted on `/v1/compliance/*`.

Plan the integration around one limit. The Compliance API's content endpoints, such as chats and files, need scopes that only a Compliance Access Key (`sk-ant-api01-...`) created in claude.ai can carry. A standalone Claude Console organization cannot create that kind of key, which puts the content endpoints out of its reach. If your Admin API key calls one of them, the answer is a 403 with type `permission_error` and a message that names the scope the endpoint family requires.